**Q: Medium vs. Low flags in the estate-and-tax-brief skill: what separates them?**

In that skill, part of Anthropic's Claude for Financial Advisors plugin, a Medium flag is a titling mismatch, meaning an account is registered differently from what the estate plan calls for. It does not misdirect an asset outright, but it keeps the plan from functioning as intended. Partial trust funding and a wrong account type are the skill's examples. A Low flag is lighter: a missing beneficiary designation where a plan default or contingent structure still applies, or a minor documentation gap. Both tiers sit below High, which covers unfunded trusts with a meaningful share of the estate and beneficiary conflicts that would actively misdirect an asset.